When a Model Context Protocol (MCP) server runs inside a company's private network, an agent built on Claude Managed Agents needs a way to connect to it. That is separate from deciding the location in which the agent's code runs, which is the job of self-hosted sandboxes. The feature that governs how Anthropic reaches those in-network servers, and so links Claude to them, is called MCP tunnels, and Anthropic provides it as part of Managed Agents.